# Which `SandboxNetworkConfig` key do you need? A decision guide for the Python Agent SDK

In the Claude Agent SDK for Python, `SandboxNetworkConfig` is the value of the `network` key in the sandbox settings. It is a `TypedDict` whose nine keys are all optional (`total=False`): `allowedDomains`, `deniedDomains`, `allowManagedDomainsOnly`, `allowUnixSockets`, `allowAllUnixSockets`, `allowLocalBinding`, `allowMachLookup`, `httpProxyPort` and `socksProxyPort`. Set only the ones your task requires. The first three concern domain names, and this guide covers the other six.

**A dev server must listen on a port or connect to localhost.** Set `allowLocalBinding` to `True`. It is a `bool` that defaults to `False`, and it grants this ability to sandboxed processes on macOS.

**A process needs a particular Unix socket.** On macOS, list the socket's path in `allowUnixSockets` (`list[str]`, default `[]`). This key is macOS only.

**A process needs every Unix socket.** `allowAllUnixSockets` (`bool`, default `False`) opens them all, and on Linux it also opens VM sockets (`AF_VSOCK`).

Treat both socket keys with caution, because a socket can lead to a system service that reaches outside the sandbox. Allowing `/var/run/docker.sock` effectively hands over full host access through the Docker API and bypasses sandbox isolation. Allow only the sockets that are strictly necessary.

**A process looks up an XPC/Mach service.** Add the service name to `allowMachLookup` (`list[str]`, default `[]`). The key is macOS only, and its entries support a trailing wildcard.

**Network requests need a proxy port.** Use `httpProxyPort` for the HTTP proxy port and `socksProxyPort` for the SOCKS proxy port. Each takes an `int` and defaults to `None`.

All of these keys affect sandboxed Bash commands when the parent `SandboxSettings` has `enabled` set to `True`.